Engineers at Ingrid's company have started asking to publish shareable web pages from their Claude Code sessions. As the administrator of the organization's Claude account, she wants to know which controls she would have before she agrees.

The pages are artifacts, live web pages that capture a session's work, and Anthropic listed the admin controls when it announced them on June 18, 2026. Admins manage access with an org-level toggle, a switch that applies to the organization, and with role-based scoping, which ties access to roles. They also set retention policies for artifacts. For a view across the whole organization, admins get org-wide visibility through the compliance API. These controls accompany the sharing rules that apply to every artifact: it is private to its author by default, viewable only by authenticated members of the organization, and cannot be made public.